**Questions and answers: drawing problems in Zoom Apps SDK camera mode**

*Where does this guidance come from?*
It comes from the camera mode example guide in the zoom-apps-sdk skill of the Zoom plugin, found at partner-built/zoom-plugin in Anthropic's knowledge-work-plugins GitHub repository. Camera mode belongs to the Layers API and puts graphics over the user's own camera feed.

*Why might an overlay never appear?*
Timing is the hazard that the guide labels critical. Camera mode depends on CEF, the Chromium Embedded Framework, and CEF is not ready immediately. According to the guide, drawing before initialization finishes fails silently.

*How can an app wait for CEF?*
The guide's quick start listens for the `onRenderedAppOpened` event with `zoomSdk.addEventListener` and draws only within that handler.

*What solution does the guide give for the race itself?*
It retries with exponential backoff, meaning that each pause is twice as long as the one before.

```javascript
async function drawWithRetry(drawFn, maxRetries = 5) {
  for (let i = 0; i < maxRetries; i++) {
    try {
      await drawFn();
      return; // Success
    } catch (error) {
      if (i === maxRetries - 1) throw error;
      await new Promise(r => setTimeout(r, 200 * Math.pow(2, i)));
    }
  }
}
```

The helper makes up to five attempts by default. After a failure it pauses 200 ms, then 400 ms, then 800 ms and so on, and an error on the final attempt is rethrown to the caller.

*How is the video mirrored for self-view?*
Passing `cameraModeMirroring: true` to `zoomSdk.drawParticipant` mirrors it. The option needs v5.13.5 or later.